An Owner (the Owner or Primary Owner role) issues the replacement credentials after a connect token leaks from a Claude Enterprise MCP tunnel. On the tunnel's page, opened from **Organization settings > Tunnels** in claude.ai, the Owner creates one new token under **Connect tokens** for each cluster or host that used the leaked token. Each new token travels through the organization's secrets manager. The engineer who runs the tunnel stack then deploys it on the matching cluster or host.